A wedding-planning startup runs a chat assistant on the Claude API, and couples talk with it over dozens of messages. The founder estimated spend by counting the tokens in one opening exchange, pricing them, and multiplying by the number of chats. The monthly bill came in far above that figure.

Comparing an estimated baseline cost per task with a known monthly bill is the standard sanity check, and a gap like this one usually has one cause: the single-turn estimate missed how conversation history grows across turns. A request late in a long chat carries much more input than the first one did. The founder should rebuild the estimate over whole conversations, or roll up the application's logged `usage` objects per task instead of per request, and then compare the new number with the bill again.